**Keeping tools an MCP server adds later switched off**

An MCP server's tool list can grow after you connect it to an agent on Claude Managed Agents (beta). Under the default, where everything the server exposes is enabled, the agent's abilities grow along with that list. An opt-in arrangement prevents this: name the tools the agent needs, leave the rest disabled, and drop any server that goes unused. The switch for it is `default_config.enabled` on the MCP toolset, set to `false`.